A payments startup is porting its admin tooling from Go to Rust. The tool manages rules that allow or block the hosts Claude can reach. The developer looks for a field called `match` in the Rust SDK, and the Go spelling doesn't help him find it either.

These rules are Bundle domain entries in the Claude Tag API, which is in beta for Claude Enterprise organizations only (`anthropic-beta: experimental-claude-tag-2026-10-21`). Their field names differ by SDK language:

- The API's `match` field is `Match` in the C# and Go SDKs and `request_match` in the Rust SDK.
- The API's `action` field is `Action` in the C# and Go SDKs.

His port should therefore turn Go's `Match` into `request_match`. Error messages use the API names, so when `domain_already_exists` reports "the same match and action", the word `match` refers to his `request_match` value. He should install the latest SDK version first.